The Quo plugin for Claude, which connects the Quo business phone system, provides nine tools. Its marketplace listing names them in this order: `send-message`, `create-contact`, `update-contact`, `fetch-call-transcripts`, `fetch-messages`, `list-users`, `list-inboxes`, `list-contacts`, and `get-contact`. Four of the nine have contacts in their names, and two have messages in theirs.